**Q: Chameleon Control: any built-in way to get a status summary for a project?**

Use the `/project-health` command. It is part of Chameleon Control, the read-only Claude marketplace plugin for asking about the buildings, apartments and controllers you manage in Chameleon Admin. The command's name includes the leading slash:

```
/project-health
```

Its output is described as a "Weekly health report for one Chameleon project". That wording sets two boundaries: the report is a weekly one, and its scope is a single Chameleon project. The command ships with the plugin's other two components, the Chameleon Control connector and the `control` skill. The plugin is for Chameleon customers in the European Union.